Ngozi is building a Windows viewer that tints each incoming video frame. She has already turned the frame into an RGB buffer and now needs it on screen. The Windows Video SDK guide in the partner-built Zoom plugin, part of Anthropic's knowledge-work-plugins repository, does this with GDI in a function named `RenderToWindow`. It obtains a device context with `GetDC`, describes the pixels in a `BITMAPINFO`, measures the window with `GetClientRect`, stretches the whole frame over the client area with `StretchDIBits`, and finishes with `ReleaseDC`.

```cpp
void RenderToWindow(unsigned char* rgbBuffer, int width, int height, HWND hwnd) {
    HDC hdc = GetDC(hwnd);

    BITMAPINFO bmi = {};
    bmi.bmiHeader.biSize = sizeof(BITMAPINFOHEADER);
    bmi.bmiHeader.biWidth = width;
    bmi.bmiHeader.biHeight = -height;  // Negative for top-down
    bmi.bmiHeader.biPlanes = 1;
    bmi.bmiHeader.biBitCount = 24;
    bmi.bmiHeader.biCompression = BI_RGB;

    RECT rect;
    GetClientRect(hwnd, &rect);

    StretchDIBits(hdc,
        0, 0, rect.right, rect.bottom,  // Destination
        0, 0, width, height,             // Source
        rgbBuffer, &bmi,
        DIB_RGB_COLORS, SRCCOPY);

    ReleaseDC(hwnd, hdc);
}
```